**Why extra trial procedures are discouraged**

Unnecessary complexity and weaker recruitment are the two possible costs of adding procedures that do not contribute to participant eligibility or to a study's objectives and endpoints. For those reasons, the NIH/FDA clinical trial protocol template advises doing such procedures sparingly and with consideration. The advice is attached to the template's visit-by-visit listing of procedures, the Schedule of Activities in Section 1.3. Anthropic's clinical-trial-protocol skill, in the anthropics/healthcare repository, contains the template as `FDA-Clinical-Protocol-Template.md`.